**Q: I'm curious about the human side of this. When the companies in IDC's Claude Code study freed up engineering time, where did it actually go?**

It went back into engineering work. In the IDC Business Value Solution Brief for Claude Code, a study that Anthropic sponsored, IDC found that each of the four enterprises redirected the freed capacity into work such as backlog, technical debt, modernization, and experimentation. IDC also described the situation these organizations were in: sustained pressure to ship software faster, to modernize aging systems, and to do more with the engineers they had. Anthropic shared these findings on December 3, 2026.